**How to connect Linkly to Claude**

Linkly is a platform for link management and analytics. Its connector is listed in the Claude marketplace for three purposes: creating and managing short links, tracking click analytics, and automating URL management. A connector gives Claude a set of named tools for an outside service, in this case Linkly.

1. Open the Linkly listing in the Claude marketplace, found at https://claude.com/marketplace/plugins/linkly-connector.
2. Choose "Add to Claude", which opens in a new tab.
3. Sign in with Linkly. Authentication runs via OAuth, an authorization method in which you log in to the service itself to grant access.

No step asks you to locate a key. The listing puts it this way: "Sign in with Linkly via OAuth; there are no API keys to copy or paste."

After signing in, it helps to know that most of the connector's tools deal with one of four subjects, namely links, click analytics, custom domains and webhooks. Three further tools stand apart from those subjects:

- `test_authentication`
- `ping`
- `list_workspaces`

Two of these names match ideas from the setup. The name `test_authentication` refers to authentication, which for this connector is the OAuth sign-in. The name `list_workspaces` refers to workspaces, and the connector's work on links, analytics, domains and webhooks happens within your authenticated Linkly workspace. The third, `ping`, is the only single-word tool name that the connector has.